`"@zoom/meetingsdk": "3.11.2-zfg"` is the dependency line that the Zoom plugin in Anthropic's knowledge-work-plugins repository shows for Zoom for Government (ZFG). It keeps the usual npm package name of the Zoom Meeting SDK for Web and sets the version to a ZFG-specific one that ends in `-zfg`. This is the first of two ZFG setup options; the second is to configure ZFG endpoints.

```json
{
  "dependencies": {
    "@zoom/meetingsdk": "3.11.2-zfg"
  }
}
```